Tobias leads a marketing team, and a colleague has asked to add a video editing connector to Claude. Before agreeing, he wants to see exactly which tools it provides, by name, so he can note them in the team's setup document.

The connector is HyperFrames by HeyGen, which lets users edit videos and build motion effects, hooks and captions with Claude. Its Claude marketplace listing names nine tools:

```
video_edits_open_panel
video_edits_wait
video_edits_apply
video_edits_list
video_comments_read
video_share_page
compose
get_project_status
video_edits_auto
```

Five of the nine share the `video_edits_` prefix: `video_edits_open_panel`, `video_edits_wait`, `video_edits_apply`, `video_edits_list` and `video_edits_auto`. Two more start with `video_`, namely `video_comments_read` and `video_share_page`. The remaining two are `compose` and `get_project_status`. Tobias copies these nine names into his document as the tool list for HyperFrames by HeyGen.